`docs/community/<name>/charter.mdx` is the path pattern that SEP-2149 (MCP Group Governance and Charter Template, created 2025-01-15, Final status) set for group charters. Model Context Protocol Working Groups and Interest Groups that already existed had to create a charter conforming to the SEP's template at that location. The deadline was 8 weeks from the SEP's acceptance.

```
docs/community/<name>/charter.mdx
```